**Q: My interactive Claude Code sessions open in auto mode, so I expected `claude -p` scripts to do the same. They don't. Is that intended?**

It is. For `claude -p` runs and Agent SDK runs, the built-in starting permission mode is `default`, also called Manual, not `auto`. Before v2.1.302, such runs could start in auto mode if they didn't fetch feature flags. To have the classifier model review calls in a script, request auto mode explicitly:

```bash
claude -p "Run the test suite and fix any failures" --permission-mode auto
```

A setting can also make Manual the built-in default. If any settings file sets `disableAutoMode` to `"disable"`, the built-in starting mode is `default`, including for interactive terminal and VS Code extension sessions.